A property manager builds a request about overdue rent in an interactive tool and plans to paste it into Claude. His worry is that a bare request would not say what his tables are called or whether a field holds dates or amounts.

The data-explorer template of the Playground plugin for Claude Code deals with this gap. A playground is a self-contained HTML file with controls, a live preview and a prompt output that the user copies back into Claude.

The template tells Claude to include schema context in that prompt output, specifically the table names and the column types. Its stated reason is to make the prompt self-contained. The prompt is also framed as a specification of what to build, not the raw query. When he clicks "Copy Prompt", the text should therefore carry both his request and the table names and column types it depends on.